An electrician forwards an invoice from a new parts supplier and asks for it to be put into her QuickBooks books, with the supplier added too.

The skills in Anthropic's Small Business plugin must not offer to do that. According to the plugin's QuickBooks report traps file, the QuickBooks connector cannot write purchases. Its write surface is sales-side only: invoices, estimates, customers, products, payment links, recurring invoices and payroll. No create-bill, create-vendor or create-expense tool exists in it.

A skill must therefore never offer to enter a bill, create a vendor or record an expense in QuickBooks. It can read bills, vendors and expenses that are already there, and it can stage the work elsewhere. An estimate or invoice for one of the electrician's own customers falls on the writable side, while her supplier's bill does not.